**Q: Is component-patterns.md in the plugin-structure skill only about organizing commands?**

No, commands are just one part of it. The file component-patterns.md is a reference document in the plugin-structure skill of the plugin-dev toolkit, found in anthropics/claude-plugins-official, and it covers advanced organization patterns for Claude Code plugins. It describes the component lifecycle, which includes discovery and activation. It gives organization patterns for five kinds of plugin content: commands, agents, skills, hooks and scripts. Two further subjects complete the file, namely cross-component patterns and best practices for scalability. It is one of the skill's two reference files, the other being manifest-reference.md.